**Our `ip_allowlist_ip_ranges` came back as an empty array. Does that mean every address is locked out?**

It's what you see while the allowlist is switched off. The Compliance API's `GET /v1/compliance/organizations/{organization_id}/settings` returns `ip_allowlist_ip_ranges` as a `string_list` setting naming the IP addresses and ranges that can access the organization. Its admin console counterpart is "IP allowlist".

Whenever the allowlist is off, the list is empty:

```json
{"type": "string_list", "name": "ip_allowlist_ip_ranges", "value": []}
```

Keep in mind that this endpoint reports effective settings, the state enforced once all policies are applied, and that state may differ from what is configured in the admin console.